**Which Claude models keep thinking cached after a person replies?**

*I'm choosing a model for an assistant that mixes tool calls with human messages, using thinking and prompt caching.*

These models preserve thinking blocks by default when user content other than a tool result is added:

- Claude Opus 4.5 and later Opus models
- Claude Sonnet 4.6 and later Sonnet models
- Claude Haiku 5.5
- Every Claude Fable and Claude Mythos model

On them, earlier thinking stays in context as part of the cached prefix, and the prompt cache remains valid. Any model outside the list handles the human message differently: adding non-tool-result user content invalidates the cache and strips all previous thinking blocks from context. User turns that contain only tool results leave the cache valid.